**Q: My guess is that wiring up the Claude API ate most of Mintlify's build time. Is that how it went?**

It went the other way. Anthropic's case study of Mintlify, a developer documentation platform, says the Claude API integration itself was straightforward. Mintlify's AI documentation assistant moved from prototype to production in two weeks, and most of that time went to prompt engineering and designing the context pipeline.

The documentation maintenance agent, which keeps customers' docs synchronized with code changes, took 3-4 weeks instead of the typical 7-8 weeks. The case study attributes that build time to the complexity of analyzing codebases and handling git operations, not to any friction with Claude.